**Three approval gates in root-cause-capa, compared**

The `root-cause-capa` skill in Anthropic's Claude for Manufacturing plugin investigates a defect recorded in a nonconformance record (NCR), drafts an 8D corrective action report, and may blame purchased material through a supplier-caused flag. Three human checkpoints limit where its conclusions can travel.

| Gate | What is checked | What it stops |
|---|---|---|
| Source NCR | Its `approval_state` must be `approved` | The 8D, the customer-facing pack and the redaction diff |
| Supplier-caused flag | The flag's own `approval_state` | The `supplier-quote-request` skill, which blocks on anything not approved |
| Redaction diff | Review by a person | Anything customer-facing leaving the plant |

The first gate does not halt the whole job. An investigation may go ahead as a draft while the NCR awaits sign-off, because collecting evidence need not wait, but nothing built on an unapproved finding goes further.

The second gate exists because the determination names a vendor as the cause of a defect and launches a hunt for an alternate source. A claim with that commercial weight needs a human owner. The owner also sees both sides: the flag's contract makes `evidence_against` and `competing_candidates` mandatory however confident the finding, so the supplier is never judged on half the picture.

The third gate closes the plugin's Chain 2. Claude is instructed to draft the customer pack and pass it to a person, and the skill never sends it.

Across all three, the investigation makes no writes to any system of record. The finished 8D is a document that the quality owner files.